Keeping a Claude Managed Agents agent off the web in Go means writing a separate config entry for fetching and another for searching. Each entry sets `Enabled` with `anthropic.Bool(false)`, and both end up in the toolset's `Configs` slice. The fetch entry uses the variant `OfWebFetch`, the search entry `OfWebSearch`, of the union `anthropic.BetaManagedAgentsAgentToolConfigParamsUnion`.

```go
noWeb := []anthropic.BetaManagedAgentsAgentToolConfigParamsUnion{
    {OfWebSearch: &anthropic.BetaManagedAgentsWebSearchToolConfigParams{Enabled: anthropic.Bool(false)}},
    {OfWebFetch: &anthropic.BetaManagedAgentsWebFetchToolConfigParams{Enabled: anthropic.Bool(false)}},
}
```